**Changing models deep into a long conversation**

Andre, a data journalist, has spent hours in Claude Code cleaning a large set of election records. He wants to finish on a different model, but that model has a smaller context window, the amount of conversation it can take in at once. His plan was to write his own recap and paste it into a fresh session.

Claude Code 2.1.301, released October 15, 2026, improved this switch. When a conversation is too long for the new model, Claude Code has the previous model summarize it first. The summary comes from the model Andre has been working with, before the smaller-window model takes over.

The step applies when the conversation is too long for the model being switched to. Andre checks his version with `claude --version` and then switches without writing the recap.